A bike-share operator's support bot keeps failing on long conversations, yet its stored history looks flawless. The cause sits elsewhere: a contractor's proxy shortens old tool results in transit and swaps upstream failures for a vague "try again" reply.

With Claude Sonnet 5.6 and other Claude models that have preserved thinking, shortening something already sent invalidates the thinking after it. The request fails the Claude API's prefix check and can get a 400 error. It makes no difference that the proxy, and not the bot, did the editing: a rewrite by a library, proxy or gateway changes the caller's history. The bot's developers might be unable to see that change or repair it.

For that reason the contractor should let the 400 error reach the caller undisguised. If the proxy recovers on the caller's behalf, it should say so.